**We enabled Skills over MCP for our Team plan, but skills from MCP servers that come from plugins still don't appear in Claude Code. Doesn't that setting cover everything?**

No, **Skills over MCP** covers connectors only. For other MCP servers, including plugin servers, Team and Enterprise members who sign in with `/login` get skills once you set `disableDirectMcpSkills` to `false` in managed settings. Put it in the highest-ranked admin source that you use.

Cloud sessions need the key in server-managed settings, and you should first check how server-managed settings affect your device settings.

Make this change only if you trust the servers your members use, because skill instructions or code can lead Claude to take unintended actions, including through prompt injection.